`latest_version_id`, a field on the plugin object in the Claude Enterprise Plugins API, identifies the plugin's newest version and should be recorded before uploading another one. The recorded value is needed to find out whether a failed upload was stored. Server errors do not rule storage out: `503 registration_pending` means the version was stored but its registration did not complete, and after any other `5xx` the version might have been stored.